**A shell command for reading workspace rate limits through Google Cloud**

Seeing a workspace's rate limits on Google Cloud (Anthropic managed) calls for two variables and a gcloud token. `ANTHROPIC_GOOGLE_CLOUD_PROJECT` names the Google Cloud project, `WORKSPACE_ID` names the workspace, and gcloud supplies the access token inline:

```bash
curl https://claude.googleapis.com/v1/projects/$ANTHROPIC_GOOGLE_CLOUD_PROJECT/locations/global/claudeOrganization/invoke/v1/organizations/workspaces/$WORKSPACE_ID/rate_limits \
    -H 'anthropic-version: 2026-10-21' \
    -H "Authorization: Bearer $(gcloud auth application-default print-access-token)"
```

The location in the URL is the fixed word `global`. This command calls List Workspace Rate Limits, a beta organization endpoint of the Claude API.